**I've used CDK for years. Can I skip the Makefile in anthropics/riv2025-long-horizon-coding-agent-demo and just run `cdk deploy`?**

The onboarding guide for this archived re:Invent 2025 demo says not to. Its instruction is to always deploy infrastructure with the make target:

```bash
make deploy-infra
```

That target automatically passes the correct values for two CDK context variables: `vpcId`, which selects an existing VPC, and `agentCoreRoleName`, which must be `claude-code-agentcore-role`. Running `cdk deploy` directly without context variables has two bad results. It creates a new VPC, and it attaches policies to the wrong role.